**A plugin defined in project settings still asks twice**

Ben, a game studio's tools programmer, wrote a plugin's details straight into the repository's `.claude/settings.json`, including a script that fetches a download token. He assumed teammates who trusted the folder would never be asked about it again.

What he wrote is an inline plugin entry with a `headersHelper`, a command whose output Claude Code sends as HTTP headers for the archive download. Two requirements apply. First, Claude Code needs the same folder trust or settings approval as for a marketplace-level command in that file. For project settings, that means accepting the workspace trust dialog for that folder itself; parent-folder trust and `-p` or SDK sessions don't count.

Second, each install or update also follows the usual acceptance rules for an entry's command. With `claude plugin install`, for example, teammates see the command and archive URL and must accept before it runs.